# Help Desk Queue: Four Tickets About Linking Cloud Accounts to Anthropic

A platform team answers internal requests about linked cloud accounts: AWS accounts, Google Cloud projects, or Azure subscriptions that the company has proved it administers, so that its Anthropic programs can apply there. Requests for those programs go through Anthropic's Verification Portal.

**Ticket 1: "Our customers use Claude through our product on Claude in Microsoft Foundry. Can I link the Azure subscription today?"**
Please don't. When your own customers reach Claude through your product on Foundry, our Anthropic account team links the Foundry organization instead. "If you use Microsoft Foundry" in "Use user profiles on a cloud platform" says what to send them.

**Ticket 2: "Our service is about to send user profile IDs from Amazon Bedrock."**
Sending them is a reason to use a linked cloud account. The same holds for user profile IDs sent from Claude Models on Google Cloud (Google managed).

**Ticket 3: "We want Enterprise Frontier Safeguards (EFS) on Amazon Bedrock. Do we begin in the portal?"**
Begin from AWS, following "Enterprise Frontier Safeguards on Amazon Bedrock". Zero data retention (ZDR) on Bedrock is also linked from AWS. For end customers, use "Set up ZDR for your end customers". For our company's own use, ask the account team how to start.

**Ticket 4: "The portal shows 'Account limit reached', yet our organization has linked only six AWS accounts."**
By default, 10 accounts can be linked on each cloud, and organizations linked together in the portal share that allowance. Our sibling organization is linked to ours and holds four AWS accounts, which brings the total to 10.